Entra Conditional Access policies that demand token protection, or a compliant or managed device, evaluate a device identity claim at sign-in. In Claude Desktop on 3P, one flow includes that claim every time, regardless of how the browser is set up, which makes it the most dependable choice for such policies on supported devices. That flow is the OS identity broker: Web Account Manager (WAM) on Windows, and Intune Company Portal with the Microsoft Enterprise SSO plug-in on macOS. Linux has no such broker.